The `.env` file beside `docker-compose.yml` stores the server API key of a self-hosted Claude Managed Agents stack under `CMA_SERVER__API_KEY`. This command copies it into the variable that the `ant` CLI uses:

```bash
export ANTHROPIC_API_KEY=$(grep '^CMA_SERVER__API_KEY=' .env | cut -d= -f2)
```

Run it in a second terminal, opened in the same directory and kept for `ant`. Leave `docker compose` commands in the first terminal, because running `docker compose up` where this variable is set passes it to the server.